**Q: Weird result: a stub that exits immediately outranks every real variant in my Claude API agent eval. How is that possible?**

Your scoring has probably made inaction the best policy. When the penalties for trying and stumbling outweigh the reward for succeeding, "do nothing" wins.

Take a scheme that pays 5 points for completing the task and deducts 2 for each misstep. An agent that finishes after three missteps ends at -1, while the stub ends at 0.

This is a degenerate policy: behaviour that optimises the metric without solving the task. Rebalance partial credit and penalties so that no such policy comes out optimal, then confirm that the stub no longer ranks first.